**Q: If I install a desktop extension in Claude Desktop, how much of my machine can it see, and does it send my stuff somewhere?**

A desktop extension is a local MCP server, packaged with MCPB (MCP Bundles), that runs on your device inside the Claude desktop app. It runs with your own user permissions, so it can access only what you can access. As for sending data, it transmits none unless the extension is explicitly designed to. That exception matters: whether data is transmitted depends on how the particular extension was built. This setup differs from a custom connector added by URL, where Claude connects to a remote server from Anthropic's infrastructure.